**`GtkVideoRenderer`: draw signal and locking**

`GtkVideoRenderer` is the GTK example renderer in the Zoom plugin's Video SDK Linux guide, kept in Anthropic's knowledge-work-plugins repository. Its constructor uses `g_signal_connect` to attach to the drawing area's `"draw"` signal. The handler it registers is a static function, `on_draw_static`, which forwards to the member function `on_draw`. The RGB buffer is shared between the SDK frame callback and the draw handler, and both lock the same `std::mutex`.

```cpp
g_signal_connect(drawing_area_, "draw", G_CALLBACK(on_draw_static), this);
```

```cpp
static gboolean on_draw_static(GtkWidget* widget, cairo_t* cr, gpointer user_data) {
    return ((GtkVideoRenderer*)user_data)->on_draw(widget, cr);
}
```